**Q: I run a small agency and my staff are exhausted from being on call. I heard the head of Zingage claims agencies can stay open around the clock without wearing their people out. Did he really say that?**

Yes. Victor Hunt, CEO of Zingage, the Claude-powered AI agent platform for home-based care, said in Anthropic's case study of his company: "Agencies can now run true 24/7 operations without burning out their teams." He paired that with a point about where owners and managers spend their effort: "The people running these agencies can redirect their energy toward growing the business and improving care quality rather than putting out fires."

Both statements are Hunt's own description of what Zingage makes possible for its customers. He contrasted it with earlier practice, when agencies had managers sleeping next to their phones to fill last-minute caregiver call-outs.